"Which year should round six cover?" types the host of a pub quiz into a question-writing tool. The backend picks that moment to have Claude condense the long chat, and the developer expects to get both a recap and an answer about round six.

Only the recap arrives. On the Claude API, a request for on-demand compaction (beta, sent with `"compaction": {"type": "summarize"}` and the `compact-2026-09-04` header) sits apart from the conversation's turns. Claude does not respond to the final message, even a direct question from the user. The `content` of the response consists of one `compaction` block, which holds the summary and its signature, with neither a reply nor thinking alongside it. The host's question is summarized together with everything else that was sent. An answer comes from a regular turn placed after the block in the next request.